Sorting labels alphabetically looked tidy to the developer of a Claude-powered server log explainer, until his eval report grouped cases by difficulty instead of by subsystem. He had also shortened each stored prompt to its first line.

Both habits conflict with the row format in Claude Platform's hill-climbing workflow (`/claude-api hillclimb`), the loop that changes an app and reruns a fixed eval. In `results.jsonl`, `tags` is an ordered list and `tags[0]` is the primary grouping key. A row tagged `["hard", "network"]` groups under difficulty, so the subsystem has to come first:

```json
{"prompt_id": "case_22", "rep": 0,
 "prompt": "...full prompt text...",
 "tags": ["network", "hard"]}
```

The `prompt` field should hold the full prompt text, since the report displays it. A shortened prompt leaves a reviewer without the input that Claude was given.